**Before and after: moving a working directory out of the head**

A coding agent on Claude Fable 5.2 renders the current directory into its system prompt on every Claude API request. Under preserved thinking, each `thinking` block is bound to the system prompt, tools and messages before it, so a directory switch breaks earlier reasoning.

**Before.** `prefix_diff.py`, comparing the two requests where the conversation first breaks, prints one attribution line per edit, each traceable to one code site:

```
system[0] changed at char 78
messages[2] (user) content[1] (text) removed
```

The first line marks the changed system prompt and leads to the template. The second marks a dropped content block, traced here to a serializer that loses a text block.

**Sorting the edits.** Nobody intended the serializer loss, so that edit is simply eliminated. The directory update is intended, so it survives in append-only form, as deliberate edits do in Anthropic's own agent products.

**After.** The system prompt is rendered once, stored with the conversation and resent byte for byte. The directory is announced in the first user turn, and a later switch arrives as an appended message:

```json
{"role": "system", "content": "Primary working directory: /repo/worktrees/x (was /repo)"}
```

A plain mid-conversation `role: "system"` message needs no beta on Claude Fable 5.2 and invalidates nothing. Because changing `system` is itself an edit, conversations already running keep the prompt from their last successful request.

Every append-only recipe rests on this rule: the transcript is the source of truth, and later information is added at the tail, never written into the head.